**Programs**, in Anthropic's Verification Portal, contains the **Enterprise Frontier Safeguards** card whose setup steps give an internal organization, the one for staff use of Claude, access to the EFS beta. Select the organization that carries your customers' traffic before following those steps. You can create a new internal organization or link one that already exists. Both choices join the two organizations permanently, and from then on only someone who is an admin of all linked organizations can make changes in the portal.